# Pitfall: the package name stayed the same, so the Ruby migration looked finished

**The situation.** A team ports a Ruby service from Amazon Bedrock to Claude Platform on AWS. The dependency list shows no difference, and the ticket is nearly closed.

**Why the list is unchanged.** Ruby uses the `anthropic` package on both platforms, just as PHP uses `anthropic-ai/sdk` on both. In other languages a migration does appear in the manifest, because the Claude Platform on AWS packages have their own names:

- TypeScript: `@anthropic-ai/aws-sdk`
- C#: `Anthropic.Aws`
- Go: `github.com/anthropics/anthropic-sdk-go/v2/aws`
- Java: `com.anthropic:anthropic-java-aws`
- Rust: `anthropic --features aws`

For Ruby and PHP, an identical package name proves nothing about the rest of the work, which includes adopting the platform-specific client (in beta).

**What still has to happen.**

*Workspace header.* Inference and resource requests must carry `anthropic-workspace-id`. The header is not applicable on `bedrock-mantle` or `bedrock-runtime`, the two Bedrock integrations, so it is an addition whichever one the service used.

*Credentials.* If the service authenticates with an Amazon Bedrock API key, it needs a newly created Claude Platform on AWS API key. The IAM permissions to use that key must be granted as well.

*Organization.* On Bedrock the service ran with no Anthropic organization, since neither integration requires one. Claude Platform on AWS creates a fresh organization during sign-up. If another department already holds an Anthropic organization, that one can't be converted.